`AWS authentication failed` is the Claude Code error for two kinds of response: a 403 from your AWS provider, or a 401 from Amazon Bedrock. The leading phrase stays fixed while the hint after it varies with your setup. A typical form reads:

```text
AWS authentication failed · run /login and select "Claude Platform on AWS · refresh credentials", or run `aws sso login --profile myprofile` in another terminal · if credentials are current, check AWS permissions and model access · API Error: 403 ...
```

Before v2.1.273, it appeared only when `awsAuthRefresh` was configured.